Customer-facing chat is the next project at a boat-parts supplier. Its backend will call the Messages API and needs stock levels from an internal tool server. Sales staff already reach that server in claude.ai, so the developer assumes the existing link can be reused.

It can't, because MCP tunnels come in two separate kinds. The sales team's link is an MCP tunnel in Claude Enterprise. It lets an organization add a private Model Context Protocol (MCP) server as a custom connector, which members then use in claude.ai. Reaching the same server from the Messages API or from Claude Managed Agents requires a different tunnel: an MCP tunnel on Claude Platform.

The supplier ends up running two tunnels for one stock server. The Claude Enterprise tunnel keeps serving sales staff in claude.ai, and the developer sets up an MCP tunnel on Claude Platform for the Messages API backend.